A marketing coordinator's skill holds a `.docx` brief and a few `.webp` banners. It showed a warning label on her old Claude Desktop install, yet a teammate with a newer install saved the same skill and got a clean result.

Skill scanning in Claude Desktop on third-party (3P) treats these files differently by version. In 20.10192.0 or later, if the rest of a skill or plugin passes, Office files that can't hold macros (such as `.docx`), databases, and media files such as `.webp` leave the result at **Pass**. The exception is a file that doesn't begin as a file of its type does. Before 20.10192.0, such a skill gets **Caution**, and before 20.3155.0 a skill with files the scan can't open isn't saved. The scan still can't open the brief or the banners, so the teammate's **Pass** doesn't cover their contents.